**Q: I'm fairly new to Docker. I've built the `research-agent` image from claude-cookbooks and only want to ask it a single question. How do I get my question and my API key into the container?**

Both go in as environment variables, using Docker's `-e` flag. This is the ephemeral mode of the Claude Agent SDK research agent, in which the container answers one prompt and exits:

```bash
docker run --rm \
  -e ANTHROPIC_API_KEY="$ANTHROPIC_API_KEY" \
  -e PROMPT="What is the Claude Agent SDK?" \
  research-agent
```

`ANTHROPIC_API_KEY` carries your key, copied here from the variable of the same name in your shell. `PROMPT` carries the single question, so replace the example text with your own. The `--rm` flag removes the container once the process finishes.